**MCP Gateway configuration file**

The MCP Gateway is the Anthropic-provided component of MCP Tunnels (private beta) that terminates inner TLS, validates IPs and routes requests to an organization's MCP servers. It reads its settings from a YAML file. Docker Compose users write that file themselves as `config/mcp-gateway.yaml`. Helm users set the fields under `gateway.config.*` in their values file, and the chart handles `listen_addr`, `tls` and `tunnel_domain` for them.

```yaml
# Helm values file
gateway:
  config:
    routes:
      docs: http://docs-mcp.internal:8080
```